**Agents and sessions: two objects with different lifetimes**

Claude Managed Agents, reached in the Anthropic Java SDK through the beta client `client.beta()`, separates the definition of an assistant from the work it does. The *agent* is the definition: the model, the system prompt and the tools are all properties of the agent object. A *session* is one run that uses an agent.

The dependency goes in one direction. No session can be created until its agent exists, which makes agent creation the mandatory first step. In Java code that step is `client.beta().agents().create()`.

An agent is persistent, so this step happens once. The create call returns an ID, the application saves it, and each later `client.beta().sessions().create` call is handed that saved ID. Ten sessions for a coding assistant therefore involve one agent and ten references to it.

The Java SDK lets a session name its agent in two ways. The short form supplies only the ID:

```java
.agent(agent.id())
```

The other form supplies a typed object, built with `BetaManagedAgentsAgentParams.builder()...build()`.

Sometimes one run needs a configuration that differs from the agent's, such as another system prompt for a single experiment. The session's `agent` field has a form for this case, called `agent_with_overrides`, which can override the model, the system prompt and the tools. The override applies to that session alone. A session created afterward with the plain agent ID uses what is set on the agent object.